"Which workspaces is this automation account attached to?" Tomasz, a contractor who has just taken over a publisher's Claude API setup, needs that answer before he changes anything.

The call he wants is "List Workspaces For Service Account", one of the Claude API's organization endpoints. It uses the `GET` method:

```
GET /v1/organizations/service_accounts/{service_account_id}/workspaces
```

In place of `{service_account_id}` he puts the ID of the service account he is examining. This is the same path used to add a workspace to a service account; adding uses `POST`, while listing uses `GET`.

The previous administrator left him an Admin API key, but it won't work here, because this endpoint does not accept Admin API keys. Tomasz must send an OAuth access token that carries the `org:admin` scope.